`--dry-run -v` turns `ant apply` into a preview for Claude Managed Agents definition files: the `ant` CLI prints the full plan, every field included, and changes nothing.

```sh
ant apply --dry-run -v agents/<name>.md environments/<name>.yaml
ant apply agents/<name>.md environments/<name>.yaml
```

The second command asks first and then creates the agent and environment. Running it again after any edit updates them. In a shell with no terminal, such as a coding agent's, that second command prints the plan and exits. It applies only with `--yes`, a flag that stands for the user's approval of the plan.